**Product spec: the billing settings screen for Linked billing**

*Goal.* Let a customer connect their Claude organization so that it pays for the Claude API requests our app makes for them. The screen relies on Linked billing, a feature of Claude Platform OAuth, which is a Beta Service and might not be suitable for production use.

*Placement.* The "Link your Claude organization" button goes on the screen where customers manage billing or integrations. Anthropic provides its HTML, colors and logo ready to copy, so no new design is needed.

*Click behavior.* The click goes to our back end, which acts in this sequence. It creates a `state` value and a PKCE code verifier (a random secret proving that we started the approval). It sends a pushed authorization request, the call that gives `auth.claude.com` the approval's details. It then redirects the browser to `https://auth.claude.com/oauth/authorize` with our `client_id` and the `request_uri` from the response.

*Repeat clicks.* A customer may leave the approval page and click again later. A `request_uri` is spent after one use and expires after 10 minutes, so the button can't point at a stored approval URL. Every click triggers its own pushed authorization request.

*Who pays.* The customer chooses the paying organization on the approval page. That page shows only the organizations that belong to the Claude account currently signed in. Someone signed in to an account outside the intended organization won't see that organization in the list, and whichever organization they do select is the one billed.

*Before launch.* While our app is not yet live, the approver has one more task on the approval page: setting a spend cap for the app. QA scripts should include that step.